To focus Claude's tone and behavior on one use case, a developer does not need a long preamble. One line such as "You are a helpful coding assistant specializing in Python." already has an effect on current Claude models, a group that includes Claude Haiku 4.5 and the Claude 4.6 and later models. The line belongs in the system prompt of the Claude API request. This technique is called giving Claude a role.